Each automated test run for a museum's audio-guide assistant should begin with no leftover agents or conversations, so the developer wrote a teardown script that removes them one at a time. The tests use self-hosted Claude Managed Agents, where he runs the server himself.

For tests, the default setup already gives a clean slate. When no database is set up, which is the default, the server holds agents, sessions, session history, and similar data in memory, and a restart erases all of it. Restarting the test server between runs replaces the teardown script.

The same default would hurt the live guide, because any restart would wipe the agents and every visitor's conversation. For that deployment he sets up a database, and the server stores agents, sessions, and session history there.